A customer who appears nowhere in Anthropic's file isn't eligible for zero data retention (ZDR) through it, though criteria that Anthropic approved in writing may still apply, and a later version deserves a fresh check. Appearing in the file isn't enough by itself either. A shared domain counts only if the listed legal name is the company holding the agreement with your business. A shared legal name without a domain match counts after you verify that identity. These three outcomes govern how companies serving Claude to customers read the ZDR eligibility list.